**Continuing a Claude Sonnet 5.5 conversation after running tools**

Once the requested tools have run, Claude needs both their results and everything said before them. The Claude Cookbook's Python example for extended thinking with tools handles this by resending the entire message list with the same settings the first request used. Keeping the tool definitions the same matters, because a Claude Sonnet 5.5 thinking block is bound to the system prompt, the tools array and the earlier messages that produced it. The continuation is simply another `client.messages.create` call.

```python
response = client.messages.create(
    model="claude-sonnet-5-5",
    max_tokens=16000,
    thinking={"type": "adaptive", "display": "summarized"},
    output_config={"effort": "xhigh"},
    tools=tools,                 # same tool definitions as the first request
    messages=full_conversation,  # the whole history, tool results last
)
```